**Code review: a Python pipeline step that adds a plugin to a Claude Tag Bundle**

This step uses the Anthropic Python SDK and the beta Claude Tag API, which is available only to Claude Enterprise organizations. A Claude Tag Bundle gives Claude tools in the Slack channels and workspaces that it's attached to, including plugins loaded into Claude's sessions.

```python
client = anthropic.Anthropic()
bundle_id = "capp_011CZkZjLP1cWxj5EtMmdgbq"

current = client.beta.organization.claude_tag.bundles.plugins.retrieve(bundle_id)

result = client.beta.organization.claude_tag.bundles.plugins.update(
    bundle_id,
    plugin_ids=[*current.plugin_ids, "plugin_01Mr2wP7sU3aJ8vX5cY6nS9t"],
)
```

**Approved: read, then write.** The two calls map to the Bundle plugins endpoints (`organization/claude_tag/bundles/plugins` in the API reference), which get and update a Bundle's plugins. An update replaces the entire list, so building it from a fresh read is correct.

**Question: who can read `ANTHROPIC_API_KEY` in this pipeline?** The update needs an Enterprise Admin API key with `write:claude_tag`. Anyone who obtains it can add code to Claude's sessions, because an added plugin's hooks and MCP servers run there. Please restrict access to the key before merging.

**Requested change: handle a refusal.** The step assumes that the add always succeeds. Bundle rules and limits determine which plugins are addable and set entry rules and limits for the list, and the API turns away a plugin that fails the conditions. If this step is reused by another organization, note too that organizations with restricted changes, including those storing data outside the US, can't add plugins with the Claude Tag API.

**Note for the runbook.** Changing a Bundle's plugins leaves an event in the Claude Tag Activity Feed. An update can also end a running session in a channel that uses the Bundle and start a new one in its place, so tell the team when this step runs.